The Delete Organization Webhook Endpoint method of the Claude API, which is in beta, answers with `404` in two access-related situations. In the first, the request lacks the header `anthropic-beta: webhooks-2026-10-07`, and the response is exactly what it would be if the API did not exist. In the second, Anthropic has not yet turned organization webhook endpoints on for the organization making the call. Both are worth checking when `DELETE /v1/organizations/webhooks/{webhook_endpoint_id}` returns that status.